Shortcuts in Claude in Chrome are saved prompts that you can reuse. After crafting a prompt that works well, save it as a shortcut. Type "/" in the chat to access your saved shortcuts, then select one to apply the same instructions instantly. Editing and deleting are done through the extension settings. You can also schedule shortcuts to automate recurring tasks. Claude in Chrome is a Google Chrome extension on paid Claude plans.